The Grafana (self-hosted) plugin, listed in the Claude marketplace, connects Claude Code to a live Grafana instance. It makes that connection via the official Grafana MCP server, the program that supplies Grafana tools to Claude Code. According to its listing, the plugin adds 40+ tools, which are intended for AI-assisted observability workflows.